**Coming from Docker: is `mount_path` like a container-side volume path, resolved from `/`?**

No. For a file resource in Claude Managed Agents (beta), `mount_path` is rooted under the session's uploads directory, `/mnt/session/uploads/`. The leading slash doesn't point at the root of the sandbox's filesystem. Take this entry in the `resources` array, written for the Python SDK:

```python
{"type": "file", "file_id": "file_abc123", "mount_path": "/data.csv"}
```

The agent reads that file at `/mnt/session/uploads/data.csv`. A `mount_path` of `/config.json` likewise resolves to `/mnt/session/uploads/config.json`. When your instructions tell the agent where an input lives, give it the full path with the uploads prefix.